Company 101 is the company background part of a report assembled by the initiating-coverage skill in Anthropic's financial-services repository, occupying pages 6-17. It has eight level 1 headings, each with content copied verbatim from the Task 1 research document with formatting converted to Word: Company Overview, Company History, Management Team, Products & Services, Customers & Go-to-Market, Industry Overview, Competitive Landscape, and Market Opportunity.